While building a research agent that reads several supplier catalogs at once, a developer answers every tab change with a friendly sentence like "Switched!" and a fresh screenshot. That reply has the wrong shape for Claude's browser use tool (`browser_toolset_20260801`).

When `new_tab`, `list_tabs`, `switch_tab` or `close_tab` succeeds, the result holds exactly one `browser_state` block, with no text and no image. This content block is how the application reports which tabs exist, and the API renders the text Claude reads from it.

```json
{
  "type": "browser_state",
  "tabs": [
    { "tab_id": "tab-1", "title": "Catalog A", "url": "https://example.com/a" },
    { "tab_id": "tab-2", "title": "Catalog B", "url": "https://example.com/b", "active": true }
  ]
}
```

The `tabs` array is the full list of open tabs after the call. Whenever it isn't empty, exactly one entry carries `"active": true`.